**Incident review: the 101st route on a Claude Enterprise MCP tunnel**

*What happened in this example.* A team ran one MCP tunnel in Claude Enterprise with 99 routes. It wanted to add an internal MCP server whose members sign in with OAuth, so it added two routes: one for the MCP server and one for its OAuth authorization server. Afterward, every route served by that tunnel stack stopped working, including the 99 that nobody had touched.

*Cause.* A tunnel holds at most 100 routes, and the count includes routes for an OAuth authorization server. The team had counted only MCP servers and believed that it was landing on exactly 100. At 101, the stack's tunnel client can't connect, so the failure takes out all of the stack's routes and not only the newest one.

*An alternative that the team ruled out.* One engineer suggested avoiding member sign-in through auto-connect with Enterprise Managed Auth. That feature doesn't work through a tunnel. Each member has to complete OAuth sign-in to the MCP server individually.

*Options.* The team could remove a route that it no longer used, or place the new server on another tunnel. A new tunnel draws on a separate limit: an organization can have 10 tunnels, after which claude.ai shows "Limit of 10 tunnels reached". Archived tunnels are left out of that count, but every unarchived research preview tunnel in claude.ai is included. The organization had six active tunnels and one unarchived research preview tunnel, seven in total, which left room for three more.